A film post-production house runs Claude's connection to its render-queue tool in Kubernetes from a chart. The install was named `render-link`, and it points at the wrong address.

This is a Helm install of an MCP tunnel in Claude Enterprise, and the settings to correct live in its values: `tunnel.domain` for the domain and `tunnel.id` for the ID. An Owner reads the right values on the correct tunnel's page. The engineer edits whichever is wrong and doesn't deploy yet, because credentials may be needed first.

Unless a step says otherwise, the Helm correction commands assume the file `values.yaml` and the name `mcp-tunnel`. This install has another install name, so `render-link` replaces `mcp-tunnel` in every step and command; `kubectl -n mcp-tunnel` becomes `kubectl -n render-link`. A research preview tunnel needs release 3.0.0 or later for these steps.